# Before and After Claude Code 2.1.336: What Was Replaced

Release 2.1.336 of Anthropic's Claude Code replaced several older behaviors in the VS Code extension and in Claude Code on the web.

| Where | Earlier | From 2.1.336 |
|---|---|---|
| VS Code: Claude button and status bar item | They opened another empty tab. | They go back to the last session tab. |
| VS Code: panel start with an API key | The sign-in screen showed first. | The panel waits for the sign-in check, so that screen no longer shows first. |
| VS Code: each change in a proposed diff | A trash icon appeared. | A chevron folds the bar, and the gutter icon reopens it. |
| Web: editing a scheduled task's GitHub trigger | A second menu could appear below the repository menu. | The repository menu lists the task's own repositories first and replaces the second menu. |

Some details do not fit the table. On a Claude tab in VS Code, the Claude button begins a new session. A signed-out user sees the chat view until the sign-in check answers. In chat tabs, Accept and Reject icons and commands respond after a click into the diff, and Ctrl/Cmd+W in the chat closes that chat.

The extension's permission prompts also gained wording. The "allow all edits" answer now discloses that deletes are allowed too, and a prompt warns before a worktree removal discards work.

On the web, Outputs gained a Show earlier files button, which searches for older files in long cloud and Remote Control sessions, and published artifacts are placed above files.